A data engineer named Yuki works with enormous SQL migration files. She is curious whether Claude Code opens them from the top or looks at a slice, and scrolling back through sessions isn't telling her much.

Claude Code's `PreToolUse` hook, a handler that runs before each matching tool call, can log this. When it matches the `Read` tool, `tool_input` contains `file_path`, the absolute path of the file to read. Two numbers may come with it: `offset` is the line number where reading starts, and `limit` is how many lines to read. Both are optional, so her Python command hook, which gets its JSON on stdin, should not assume that they exist.

```python
import json, sys

tool_input = json.load(sys.stdin)["tool_input"]
with open("reads.log", "a") as log:
    print(tool_input["file_path"], tool_input.get("offset"),
          tool_input.get("limit"), file=log)
```